**Choosing a quiet time and rehearsing first**

Pick a period with few running sessions, and practice on a staging cluster beforehand, when migrating self-hosted Claude Managed Agents sandboxes on Google Kubernetes Engine. The reason is that sandboxes may not work during a span that opens with the GKE cluster upgrade. That span closes only when the move from the Agent Sandbox `v1alpha1` API to `v1beta1` is complete.